Cost Breakdown Raw Transactions is, per the TRES Finance report catalog, the deepest transaction export in TRES Finance. Its API type is `COST_BREAKDOWN_RAW_TRANSACTIONS`, and it has one Excel tab, raw_data. The report includes every column of Realized Gains & Losses and adds five lot columns, where COGS means cost of goods sold: COGS Lot Date, COGS Lot Price, COGS Lot Quantity, COGS Lot Wallet and COGS Lot TX Hash.